**Will the upgrade from 0.17.0 swap out the placeholder server API key for me, or is that my job? Self-hosted Claude Managed Agents.**

It's your job, and it comes before the upgrade. If you're on 0.17.0 or earlier and the server API key is still `<pick-a-strong-server-api-key>`, the new release won't start, because that value is publicly known. Replace it on the running release at a time when no session is running, with a key from:

```bash
openssl rand -hex 32
```

Once the servers restart, any client still sending the sample key receives a `401` error. Someone may have used the sample key, so revoke environment keys that you don't recognize and check your agents and vault credentials for changes.